The quality checklist in the initiating-coverage skill of Anthropic's anthropics/financial-services repository lists seven valuation items for the XLS financial model. These are a complete DCF (discounted cash flow) model with all calculations shown, a WACC (weighted average cost of capital) calculation with all components, a terminal value calculation, a comparable companies analysis of 5-10 companies, a precedent transactions analysis of 5-10 deals, a Bull/Base/Bear scenario analysis, and two sensitivity tables.